**Do I need to count input tokens to max out Claude's output?**

*I've always subtracted the prompt's token count from the context window to pick `max_tokens`. Is that arithmetic required on the Claude Messages API?*

It isn't. The `model_context_window_exceeded` stop reason lets you ask for the maximum possible output without calculating the input size. Set a large `max_tokens`, send the request, and check `stop_reason`, the field that says why generation ended. A value of `model_context_window_exceeded` signals that the response filled the model's context window, so you received as many tokens as your input left room for.

Treat such a response as truncated, since it ended at a limit and not naturally. If the request enables Resumable Messages (beta), follow that feature's steps for this stop reason instead.